**Is my task a good fit for an in-chat interface in Claude?**

Booking, ordering, and scheduling each have a clear beginning and end. Reviewing a document, analyzing data, or coordinating a project fits naturally into a chat. Message search results, conversation threads, and team member profiles supply communication and collaboration context. All of these, along with information a person can act on right away and features that meaningfully extend what Claude can do, are good candidates for an MCP App, an interactive UI shown within Claude's conversational flow. The common test is whether the user can complete the task inside the conversation.